Wen, a graduate student on a Pro plan, returns to a long literature-sorting task that she started on her laptop in September. The work stopped partway through. She remembers closing the lid and leaving for the library while it was running.

Her task was a local session in Claude Cowork, Claude's feature for multi-step work. On Pro, Max, and Ultra plans, local sessions are tasks started on your computer before October 6. A local session needs the Claude Desktop app open throughout the entire task. If the app was closed or the computer went to sleep, the session may have ended, which matches what happened to Wen.

Whenever a local session is working, she should keep Claude Desktop open and her computer awake. Cowork sessions in the cloud differ, because they keep running in the background.